**Relink triggers for a connection with a refresh token**

Relink triggers are the cases in which a Linked billing customer (Claude Platform OAuth, beta) whose connection has a refresh token should be linked again:

* A refresh returned `invalid_grant`, or you stopped refreshing the customer after a failed refresh. Rule out a suspension and a cause on your side first.
* A refresh token was lost or leaked, or the code exchange's response was lost.
* The refresh token is near its 1-year expiry.
* You changed your app's operator service account, and you use this customer's OAuth tokens.